**MCP servers in Claude Code 2.1.69 and 2.1.70**

Claude Code, Anthropic's agentic coding tool, gains extra tools by connecting to MCP (Model Context Protocol) servers. Versions 2.1.69 and 2.1.70 changed how those servers authenticate, how failures are reported, how binary results are handled and where servers are managed.

*Authentication.* Version 2.1.69 added the `oauth.authServerMetadataUrl` config option for MCP servers. It specifies a custom OAuth metadata discovery URL and is meant for cases where standard discovery fails.

*Failure reporting.* Before 2.1.69, a claude.ai MCP connector that failed would silently disappear from the tool list. That release changed the behavior so that a failure shows a notification.

*Binary results.* Some MCP tools return binary content such as PDFs, Office documents or audio. Earlier versions dumped this content into the conversation context as raw base64. From 2.1.69, Claude Code saves the decoded bytes to disk and gives the file the correct extension. The WebFetch tool received a related change in that release: it saves binary responses alongside its summary.

*Management in VS Code.* Version 2.1.70 brought a native MCP server management dialog to VS Code. It opens from the chat panel with this command:

```
/mcp
```

In the dialog a user can enable or disable servers, reconnect, and manage OAuth authentication without switching to the terminal. It was one of three VS Code additions in 2.1.70. The other two were a spark icon in the activity bar, which lists all Claude Code sessions and opens them as full editors, and a full markdown document view for plans, where comments can be added to provide feedback.